Each palette tweak at Ingrid's cosmetics company ends in a ticket asking someone to update /on-brand, the shared brand skill built in Claude Cowork. The tickets pile up.

A scheduled task replaces them. Ingrid asks Claude to set one up, or opens Scheduled in the sidebar:

```
Set up a scheduled task for Mondays at 9am: re-read Brand / System-Source and the Figma library and rebuild /on-brand, then give me a short changelog of what the skill now enforces differently.
```

Each Monday at 9am, Claude re-reads the guidelines folder (here named Brand / System-Source) and the Figma library, drafts an update to /on-brand, and gives her the changelog. If the task uses a folder on her computer, the computer must stay on and awake with the Claude desktop app open.